**One check needs no request, the other waits for it**

A schema for Claude structured outputs (JSON replies that follow a schema) gets examined at two moments when it comes from the Java SDK. The first examination happens inside the SDK with no request sent, and it can be switched off with `JsonSchemaLocalValidation.NO`. The second is carried out by the API once the request arrives. The first is named local validation and the second remote validation. An outdated SDK version can make them differ, with the local check refusing a schema that the remote one accepts.